**I'm a slow typist and would much rather speak. What did Anthropic add for talking to Claude?**

Anthropic announced a product update titled "Talk instead of type with Claude in more apps and languages." It describes three things you can do. You can dictate in almost any app on your computer, you can have Claude help you write, and you can translate conversations out loud.

For someone who types slowly, dictation is the most direct fit, since it reaches across apps on the computer. Note the wording "almost any app": Anthropic does not claim that dictation works in every one. The translation feature is also spoken, turning a conversation into another language out loud.